**File searches that `Bash` checks never see**

A rule or hook that watches shell commands for file searches can miss searches made from Claude's JavaScript in Claude Code's experimental Code Mode. By default that code has a route that involves no `Bash` command: the `Grep` and `Glob` tools. Close the gap with whichever mechanism you already use for `Bash`. To demand approval, list `Grep` and `Glob` in your `ask` rules; to take both tools away, list them in `deny`. To inspect each search, give a hook the matcher `Grep|Glob` and examine `pattern` and, when present, `path`.